**Q: A colleague told me I can give Claude our brand guidelines and have the Getty Images integration find pictures that suit them. Is that true?**

Yes, going by the Claude marketplace listing for the Getty Images MCP server. One of its key features, titled "Match visuals to your brand," lets you share your brand guidelines and then quickly find options that fit them. The listing names three qualities that the results are meant to match: your palette, your style, and your tone. This happens within the Claude conversation, where the server also handles searching and licensing. You need an existing Getty Images Premium Access subscription or Editorial Subscription permission to use it.